**A teammate says there are just "built-in" tools and "custom" tools in the Claude API. Is that the right way to split them?**

That split hides the distinction that matters most, which is where the code runs. Every Claude API tool belongs to one of three buckets:

- **User-defined tools** are client-executed. You write the schema and your application runs the code.
- **Anthropic-schema tools** are also client-executed. Anthropic publishes the schema, but your application handles execution.
- **Server-executed tools** are run by Anthropic.

Calling the last two "built-in" lumps together tools that you have to execute with tools that you don't. The bucket determines what your application is responsible for, so identify it for each tool before planning the integration work.